**Q: I suspect an accidental space at the end of an `allowRead` path now matters in the Claude Code sandbox. Am I right?**

You are. Claude Code 2.1.349 changed how the sandbox treats paths that end in a space on macOS, Linux and WSL. For such a path, `allowRead` and `allowWrite` open only that exact name, trailing space included. A space typed by mistake therefore points the rule at a different name from the one you meant. Anthropic's advice is to remove stray spaces from these paths, so check both your `allowRead` and your `allowWrite` entries.